**What type comes out of a Claude stream in C#, and how do I tell items apart?**

*I expected `CreateStreaming` to yield strings. Instead each item is some event object, and I don't know how to check which kind I'm holding.*

Every item read from `client.Messages.CreateStreaming(parameters)` in the Claude API C# SDK is a `RawMessageStreamEvent`. You test its kind with a TryPick method. Used as an `if` condition, it checks for one kind of event and hands the picked event back through an `out` variable:

```csharp
await foreach (RawMessageStreamEvent streamEvent in client.Messages.CreateStreaming(parameters))
{
    if (streamEvent.TryPickContentBlockDelta(out var delta))
    {
        // delta is the content block delta event
    }
}
```

The other pickers are `TryPickStart`, `TryPickDelta`, `TryPickStop`, `TryPickContentBlockStart` and `TryPickContentBlockStop`. For the text you were expecting, follow up with `delta.Delta.TryPickText(out var text)` and read `text.Text`.